Before approving a new dependency for a freight-tracking backend written in Ruby, a tech lead asks three things about calling the Claude API: will the team get type information, what actually sends the HTTP requests, and does someone need to write code for managing a pool of connections?

The Anthropic Ruby SDK, the `anthropic` gem for Ruby 3.2.0 and higher, answers all three. It ships with comprehensive types and docstrings in three formats: YARD, RBS, and RBI. Its HTTP transport, the layer that carries requests to the API, is `net/http` from Ruby's standard library. Connection pooling is provided through the `connection_pool` gem, so the freight team has no pooling code of its own to build. The lead can record `net/http` as the transport and `connection_pool` as the pooling mechanism in the review.